**`"config"` after a failed permission request**

`"config"`, a `source` value on Claude Code's OpenTelemetry event `claude_code.tool_decision`, usually means that a tool call was decided automatically without prompting. Claude Code reports the same value when the permission prompt request itself fails. Examples include an invalid result returned by the Agent SDK's `canUseTool` callback or by the `--permission-prompt-tool` tool, and an input stream that closes while the request is still pending.